List Mode in the Common Room plugin's prospect skill ends with an offer as well as a save. When saving the approved rows of a list that the seller brought, Claude is told to offer two follow-ups for the Strong-fit contacts, those given the Strong rating in the fit-scoring step. One is to enroll them, and the other is to add them to a call list. The skill points to contact-actions for these follow-ups.